At a subscription software company, finance and sales keep bringing different revenue totals to the same meeting because each group wrote its own query. The head of analytics wants one approved way to calculate the figure, and a visible sign on any chart that uses it.

Certified queries in Claude Data (formerly Claude Dashboards) do this. According to Anthropic's Claude changelog, a data team can certify the queries everyone should use, and charts built on those queries carry a certified badge. The analytics team would certify its revenue query, and anyone in the meeting could check a chart for the badge to see whether it rests on a certified query. The feature was released in beta when Claude Data became generally available.